**Why "Session cost (estimate)" gives way to organization text**

Users of Claude Desktop on third-party (3P) may find their organization's own text above the message box where the "Session cost (estimate)" line used to be. That swap happens on version 4.16336.0 or later when two settings are active together. One is `sessionStatusLine`, which turns on the status line printed by an installed program. The other is `inferenceModelPricingEnabled`. With both in place, the status line takes over from the cost line.